Beta status applies to the whole Anthropic Terraform provider, the tool for managing Claude Platform resources as code. During the beta, resource types such as `anthropic_beta_agent` can change, and so can the arguments that they accept. The recommended safeguard is to commit your Terraform lock file. With the lock file committed, you choose when your configuration adopts those changes.